The engineers for a bank's AI agent project are already assigned. Now a division head must ask other departments to lend people, and their managers want to know how much time is involved.

Anthropic's financial services guide to building autonomous AI agents offers resourcing suggestions in FTE (full-time equivalents). For business stakeholders, it suggests 1-2 FTE business analysts for requirements gathering, 1 product owner for stakeholder management, prioritization and user testing coordination, and 0.5-1 training lead for user adoption and documentation.

For risk and compliance, it suggests three roles at 0.25 FTE each. A model risk manager brings expertise in SR 11-7, a model risk guideline. A compliance analyst has experience with FINRA/SEC regulations and AI governance. Information security handles security assessments and access reviews. The division head can request a quarter of a full-time role for each.